**Q: Our internal process changed last quarter. I was going to put "until the end of this month, do it the old way" in our Agent Skill. Any objection?**

Yes: that is time-sensitive information, which an effective Skill leaves out. If the earlier approach must be recorded, confine it to an "old patterns" section.

While you're revising `SKILL.md`, check three related qualities. Terminology should be consistent throughout, so choose one term for a thing, such as "field," and keep to it. Examples should be concrete instead of abstract, such as an actual command like `python scripts/pdf_to_images.py form.pdf`. Workflows should have clear steps, for instance convert the PDF to images, analyze each page, then identify the form fields.